**plan-payroll: docx, md, notion and canva output**

Anthropic's plan-payroll skill, from the Small Business plugin, supports four output preferences besides its default HTML visual artifact. For docx or md, the recap becomes a DOCX or markdown file. For notion, Claude is told to create a Notion page through the connector at a named destination without overwriting anything. For canva, it creates a Canva Doc through the Canva connector as a new design on every run, named with the date, and turns tables into lists. When Notion or Canva is not connected, the recap falls back to the visual artifact with a statement of that reason.